**Under load, my "async" Claude calls in Java sometimes block the thread that makes them. How is that possible?**

You may be filling the completion executor, the executor each Anthropic Java SDK client uses to start async requests, process responses and run callbacks chained with methods like `thenApply`. By default it has up to 64 threads.

Once all 64 are busy, new work runs on whichever thread submits it. That can block the thread that made the call, or one of the HTTP client's threads. Callbacks that block, such as ones querying a database, are one way to occupy every thread. If yours do, supply your own executor through the `completionExecutor` builder method, available in the latest version of the Java SDK.